At a company that sells smart thermostats, pushing a branch to staging is slow, and engineers write the release note in a separate window while they wait. They would prefer that the agent running the deploy wrote it during that gap.

Async tools in Claude Managed Agents (beta, header `managed-agents-2026-04-01`) fit this goal: the client can message the agent while a slow custom tool is still running. The tool's definition needs no change, and async tools are turned on when the session is created. Anthropic's Python tutorial client works in three moves. It starts `deploy` when the call's event arrives, requests the note in the meantime, and returns the deploy result once it's ready.

```python
case "agent.custom_tool_use" if event.name == "deploy":
    threading.Thread(target=deploy, args=(event.id, event.input)).start()
    send_message("While that runs, draft the release note.")
```

Here `send_message` sends a `user.message` event, and `deploy` sends the result. The client doesn't check permission outcomes, so use it only with `always_allow` tools.